# Five mistakes to avoid when replacing a Claude Enterprise MCP tunnel connect token

**1. Revoking first.** Replacing a connect token, which the tunnel client reads at startup, has a fixed order. Every install of the tunnel moves to the new token, and only afterward does an Owner revoke the old one.

**2. Treating a leak as routine replacement.** A leaked token calls for the procedure for responding to a leaked credential. That holds for research preview tunnels too.

**3. Losing track of the new token.** claude.ai displays it once. The Owner sends it through your secrets manager and leaves the old token active, and you record the new token's expiry before switching installs.

**4. Overwriting a Secret that you manage yourself.** On a Helm install where you create the token's Secret, make a new one:

```bash
(
  printf 'Connect token: '; read -rs TOKEN; echo
  [ -n "$TOKEN" ] && printf %s "$TOKEN" |
    kubectl -n mcp-tunnel create secret generic "tunnel-connect-$(date +%Y%m%d%H%M)" \
      --from-file=connect-token=/dev/stdin
)
```

`kubectl` responds with the new Secret's name. An install with a different install name uses that name instead of `mcp-tunnel`.

**5. Skipping the restart when a secrets tool owns the Secret.** This Helm case is the reverse of the previous one, because the existing Secret is kept. Have the tool write the new token and verify that the Secret holds it. Then set `tunnel.tokenVersion` to any new value, apply the change, and wait until the old pods have all gone and each new pod is Ready, meaning connected to Anthropic.